Reducing future ticket volume is the stated reason that Anthropic's Customer Support plugin turns resolved issues into knowledge base articles. Its README offers an illustrative case in which webhook notification setup has just been resolved for the third customer in a month. The output shown is a search-optimized how-to article covering prerequisites, step-by-step instructions, verification steps and common issues. The slash command that drafts such articles is `/kb-article`.